To give a Zoom Team Chat chatbot message a title, a subtitle and some content, a developer puts the title in `head.text`, writes the subtitle as `sub_head: { "text": ... }` inside `head`, and lists components in the `body` array. The header can be left out. Entries in `body` are told apart by their `type` value, such as `message`. The Zoom plugin's message card reference, in Anthropic's knowledge-work-plugins repository, says that every chatbot message wraps these parts in one JSON object named `content`.

```javascript
{
  "content": {
    "head": {
      "text": "Build #123 Complete",
      "sub_head": { "text": "main branch" }
    },
    "body": [
      { "type": "message", "text": "Hello, this is plain text" }
    ]
  }
}
```